`time.monotonic()` is the Python tool for putting a hard wall-clock deadline on raw-HTTP polling of Claude Managed Agents events. Track it at the loop level and bail out explicitly, because `requests` and `httpx` timeouts are per-chunk read timeouts and do not cap total time.

```python
import time

deadline = time.monotonic() + 300
while True:
    if time.monotonic() > deadline:
        break
    # poll GET /v1/sessions/{id}/events
```

The SDK's `sessions.events.stream()` and `sessions.events.list()` are preferable to hand-rolled HTTP.